**Framing partial summaries so Claude combines them**

*Fifteen chunk summaries in a Python list. How do I hand them back to Claude?*

In Anthropic's meta-summarization example, where a long legal text is summarized chunk by chunk and then merged, the list is joined with an empty string and wrapped in `<chunked_summaries>` tags:

```python
details_to_extract_str = "\n".join(details_to_extract)

final_summary_prompt = f"""
You are looking at the chunked summaries of multiple documents that are all related.
Combine the following summaries of the document from different truthful sources into a coherent overall summary:

<chunked_summaries>
{"".join(chunk_summaries)}
</chunked_summaries>

Focus on these key aspects:
{details_to_extract_str}
"""
```

The opening lines tell Claude that the inputs are chunked summaries of related documents and ask it to merge them "from different truthful sources into a coherent overall summary." Here `details_to_extract` is your list of aspects to cover, joined one per line. The full example, which defaults to Claude Opus 5.6, follows this text with output-format instructions.